**Restoring EFS bucket roles with Terraform: which command?**

*We created our customer-owned S3 bucket for Enterprise Frontier Safeguards with Terraform, and a cleanup job removed the IAM roles Anthropic uses.*

Open the bucket's Terraform file and look at its header, which contains the apply command. Run that command again from the same folder you used originally, with the same region and the same values. For Enterprise Frontier Safeguards (EFS, in beta), the goal is to get the roles back exactly as they were before Anthropic lost access to the Amazon S3 bucket, so keep all three unchanged. If you no longer have the original folder, contact your Anthropic account team at once.